**Hit the context limit in Claude Code. How do I know if auto-compact is off?**

*I got a context-limit error mid-session. I think I may have switched auto-compact off at some point, but I can't remember, or where to change it back.*

The error itself should tell you. Since Claude Code 2.1.235, released on August 18, 2026, the context-limit error states when auto-compact is turned off, and it points you to `/config` to re-enable it. So read the message: if it says auto-compact is off, open `/config` and switch it back on there. Versions before 2.1.235 did not include that hint in the error.